**Tuning Claude requests without leaving ZDR or HIPAA readiness**

Faster inference, a system message partway through a conversation, and a token count before sending all stay inside Anthropic's zero data retention arrangements (Legacy ZDR and the beta Enterprise Frontier Safeguards ZDR) and HIPAA readiness. In the Claude Messages API, these are fast mode (`speed: "fast"`), `role: "system"` messages and `/v1/messages/count_tokens`. The same full eligibility covers `effort`, `inference_geo` for data residency, citations and the `search_results` source. Under Legacy ZDR, Covered Models (those requiring 30-day retention by default) are included only for qualifying organizations. The EFS ZDR rating is for `api.anthropic.com`.